**Before you connect MCP to an async agent**

An agent already runs its tests as an async tool on the Claude Messages API, and the next step is to use the MCP connector in the same requests. The loop needs more code first, and the same is true if the addition is programmatic tool calling or a server tool. Starting from the "Build an async tool loop" tutorial or from the sample Python loop gives you none of that code. What you write is the set of cases for requests with server tools.